Anthropic's AI Fluency Index report, published February 23, 2026, split its sample of Claude.ai conversations into 1,209 that involved artifacts (code, documents, interactive tools and other outputs) and 8,621 that did not. In the artifact group, behaviors under the "description" and "delegation" themes, such as clarifying a goal or specifying a format, were more common. All three "discernment" behaviors were less common there: checking facts, questioning the model's reasoning, and identifying missing context.